**Sending the server-side fallback beta on every call**

Server-side fallback, which has the Claude Messages API retry a refused request on another model, is still in beta. Its beta name, `server-side-fallback-2026-07-01`, goes with each request that uses the feature. With the Python SDK, the call is `client.beta.messages.create`, and the name is passed in the `betas` list:

```python
client = anthropic.Anthropic()

response = client.beta.messages.create(
    model="claude-opus-5-6",
    max_tokens=1024,
    fallbacks="default",
    messages=[{"role": "user", "content": "How do I prevent buffer overflows in C?"}],
    betas=["server-side-fallback-2026-07-01"],
)
```